**Q: I'm an admin and we've disabled fast mode. Can a developer bypass that in Claude Code with those "skip check" environment variables?**

No. `CLAUDE_CODE_SKIP_FAST_MODE_ORG_CHECK` and `CLAUDE_CODE_SKIP_FAST_MODE_NETWORK_ERRORS` change only the client-side availability check, the step where Claude Code decides whether to offer fast mode (the faster configuration with a higher cost per token). They help with gateways and proxies that interfere with that check, and they don't alter what the API accepts.

When the API rejects a fast mode request because your organization has fast mode disabled, Claude Code retries that request at standard speed and turns fast mode off. From then on, `/fast` tells the developer that the organization has disabled fast mode.